# Worked example: tracking workspace attachments across a detach

A team has a Bundle attached to a Slack workspace and wants Terraform to report that attachment. It uses `anthropic_beta_claude_tag_bundle_targets`, a data source of the Anthropic Terraform provider, which is in public beta. Each item the data source returns is a Bundle Target, the record of one Slack channel or workspace attachment.

```hcl
data "anthropic_beta_claude_tag_bundle_targets" "team" {
  bundle_id = "capp_..."
}

output "workspace_targets" {
  value = {
    for t in data.anthropic_beta_claude_tag_bundle_targets.team.items :
    t.id => t.slack_workspace_id if t.type == "slack_workspace"
  }
}
```

The block sets no `betas`, yet the request still carries `experimental-claude-tag-2026-10-21` in its `anthropic-beta` header, since the data source always sends that value. The provider's `betas` are sent as well, and any values placed in the data source's optional `betas` list would be added alongside them.

The filter relies on `type`, which is either "slack_channel" or "slack_workspace". Keeping only the second leaves the workspace attachments. For each one, the output maps the Bundle Target's `id`, beginning with `btgt_`, to `slack_workspace_id`, the identifier of the attached Slack workspace, beginning with `slws_`.

Using `id` as the map key works because no two Bundle Targets have the same one. Later the team detaches the Bundle from the workspace and attaches it again. The same Bundle and the same target always produce the same `id`, so the key in the output matches the earlier one. The identifier is opaque, so the team uses it only as a key and reads nothing from its contents.